Viewing the current user's Zoom team chat channels involves fetching a channel, listing its members and administrators, listing its mention groups and the members of a mention group, listing the user's channels, and searching the user's or account's channels. These seven APIs are grouped under a single classic OAuth scope in the Zoom plugin's reference in Anthropic's knowledge-work-plugins repository. That scope, described as "View current user's team chat channels", is `chat_channel:read`.